**Semantic search and lexical search in hybrid RAG**

Semantic search and lexical search are the two halves of a hybrid search in retrieval-augmented generation (RAG), as taught in Anthropic's Claude with Google Cloud's Vertex AI course. Semantic search uses embeddings and vector databases to match text by meaning. Lexical search uses classic text search to match exact terms. A hybrid setup runs both and merges what they return.